**Should our production pipeline run on someone's Agent SDK credit?**

*We're on Claude Team and want to run a shared production automation with the Agent SDK. Our lead has a Premium seat. Can we just lean on his monthly credit?*

For shared production automation, use Claude Platform with an API key, which gives you predictable pay-as-you-go billing. The monthly Agent SDK credit, available to eligible Pro, Max, Team, and Enterprise users starting June 15, 2026, is sized for individual experimentation and automation. Your lead's Premium seat carries $100 a month, and teammates' credits can't be pooled to enlarge it. Once it's spent, Claude Agent SDK requests stop until the credit refreshes, unless usage credits are enabled. An API key doesn't come with a monthly credit.